An executive assistant preparing a board packet asks the legal team whether the warning at the head of a patent memo could be toned down or moved to a footnote.

The memo was produced by the fto-triage skill in Anthropic's ip-legal plugin (claude-for-legal repository), and the warning begins "This is not a freedom-to-operate opinion." The skill calls it "The loudest guardrail in the plugin" and tells Claude: "Say this at the top of every output. Do not drop it. Do not soften it. Do not let the reader skim past it."

The disclaimer says the decision to launch, make, use, sell or import is a business decision informed by a formal freedom-to-operate study and counsel's judgment, not by the triage. It adds that a registered patent attorney or agent evaluates before anyone relies on the triage for a product decision.